The expression `new AnthropicClient { ExtraHeaders = ... }` is rejected by the compiler in Anthropic's C# SDK for the Claude API. Extra HTTP request headers have two working homes. One is a `ClientOptions` object passed to the `AnthropicClient` constructor, and the other is `WithOptions`, which returns a copy of an existing client.

```csharp
// Does not compile:
// new AnthropicClient { ExtraHeaders = ... }

AnthropicClient client = new(new ClientOptions
{
    ExtraHeaders = new Dictionary<string, string> { ["anthropic-workspace-id"] = "wrkspc_..." },
});
```